**Q: With Zoom's GraphQL API, I figure I need three calls to get a meeting, its host and its attendees. True? Also, how do I list someone's meetings?**

One call is enough. In the GraphQL examples of the partner-built Zoom plugin in Anthropic's knowledge-work-plugins repository, a single `meeting(id: $meetingId)` query to the beta Zoom GraphQL API returns the meeting's details, its `host` and its `participants`:

```graphql
query GetMeetingDetails($meetingId: ID!) {
  meeting(id: $meetingId) {
    id topic startTime duration
    host { id firstName lastName email }
    participants {
      edges { node { name email joinTime leaveTime } }
    }
  }
}
```

To list a user's meetings, nest `meetings(first: 50)` under `user(id: $userId)` and select node fields such as `topic`, `startTime`, `duration`, `timezone` and `joinUrl`:

```graphql
query ListMeetings($userId: ID!) {
  user(id: $userId) {
    meetings(first: 50) {
      edges { node { topic startTime duration timezone joinUrl } }
    }
  }
}
```